Moving between pages and reading them takes four actions in Anthropic's Browser Automation Demo (claude-quickstarts, `browser-use-demo`). To search for text and highlight matches, Claude calls `find` with the required text. Pulling out all of a page's text content is done by `get_page_text`. The DOM tree with element references (refs) comes from `read_page`, which can be filtered with `text="interactive"`. Opening a URL, or stepping through history with "back" or "forward", uses `navigate`, whose text is also required.